A machine-learning researcher submits an idea he is proud of, and the IP team has to turn it down. A two-word rejection would tell him nothing about what went wrong.

Anthropic's invention-intake skill, in the claude-for-legal ip-legal plugin, requires every DECLINE verdict to rest on a concrete reason the inventor can understand. "Not patentable" is not an acceptable decline reason. The skill's own example of an acceptable one is "barred by your paper at NeurIPS 2023 — the US one-year bar ran in December 2024." That wording names the specific disclosure that barred the invention and says when the US one-year grace period ended. If the team picks the decline option from the memo's next steps, Claude offers to draft the inventor thank-you and archive the disclosure with the declination reason.